In the Anthropic Rust SDK, `client.beta().models()` is the beta resource for model information, and it has two methods. `retrieve(ModelRetrieveParams)` sends `GET /v1/models/{model_id}` and, once awaited, returns a `BetaModelInfo` for that one model. `list(ModelListParams)` sends `GET /v1/models` and returns `Page<BetaModelInfo>`, a page of `BetaModelInfo` items.

```rust
// retrieve_params is a ModelRetrieveParams
client.beta().models().retrieve(retrieve_params).await

// list_params is a ModelListParams
client.beta().models().list(list_params).await
```